A lab technician has six folders of output from testing a skill that formats experiment summaries. She wrote down what each summary must contain and now wonders who decides whether a run met those conditions, and where the verdict is kept.

In the skill-creator skill from Anthropic's claude-plugins-official repository, this is the grading step, which starts once all runs are done. Claude spawns a grader subagent, or grades inline instead. The grader reads `agents/grader.md` and evaluates each assertion, meaning each pass/fail check, against the outputs of the run.

The results are saved to `grading.json` in each run directory, so every one of the technician's six runs gets its own file. The outcomes later appear in the results viewer under a collapsed "Formal Grades" section showing assertion pass/fail.